**A user-added MCP server is missing on a Linux or macOS SSH host**

When a user's own local MCP server does not appear in a Claude Desktop SSH remote session on a Linux or macOS host, check the command that starts it. A command given as a path under a Windows folder such as `C:\`, or under a macOS folder such as `/Applications/`, makes Claude Desktop leave the server out. The rule applies to servers that users add under **Settings > Developer**.